After a week of pushes, Priya's pull request has been checked only piece by piece. She is thinking of closing it and opening a fresh one so that Claude looks at everything again.

She doesn't need to. With Code Review, Claude's managed review service for GitHub pull requests, one comment does it:

```text
@claude review
```

This starts a single review that covers the whole pull request. It reports what automatic re-reviews leave out: findings on unchanged code, nits (minor issues) and pre-existing findings (bugs older than the pull request).

Priya must post it as a new top-level comment, with the command on one line at the start, on an open pull request, and she needs write, maintain, or admin permission. If a review is already running on the latest commit, she should wait for it to finish first.